The network admin for a bike-share operator has drafted a tidy change: on the gateway that carries the trip-support bot's Claude API calls, switch on the newest encryption protocol and switch off everything older. The goal is to be ready for Claude's new certificates.

Half of that plan is risky. Adding P-384 support, which the new certificates for `api.anthropic.com`, `platform.claude.com`, and `claude.ai` call for, should be purely additive. Turning off the TLS versions and curves that are already enabled can break connections, so they stay on.

Placement matters as well. On a proxy or gateway, the fix belongs on the outgoing connections, the ones leaving toward Claude. There the admin enables either TLS 1.3 (recommended) or the P-384 curve, `secp384r1`. Afterward, a request to `https://code.claude.com/docs` through the gateway, with the bot's client and TLS settings, tests the result.